**Q: Is `external_key_id` mandatory on the create-workspace request? And if I set it, can I clean up the key record later?**

It's the conditional field. When you create a customer-linked Enterprise Frontier Safeguards (EFS) workspace through the Admin API on Claude Platform, you set `user_profile_id`, `safeguards_storage`, and `transcripts_storage`. You add `external_key_id` only if you registered an encryption key for that customer, and its value is that key.

You can't clean it up afterward. Attaching the key is permanent, and Anthropic's record of the key can't be deleted, even after you archive the workspace and delete the customer's user profile. During the beta, talk to your Anthropic account team before you register a customer's key.